**Which resources work when a scheduled deployment runs on a self-hosted environment?**

*We run Claude Managed Agents in a self-hosted environment. I figured a scheduled deployment there could attach a GitHub repo, some files and a memory store. Right?*

Only one of those three works there. A Managed Agents deployment (the beta object that creates sessions on a cron schedule) targeting a self-hosted environment can attach `memory_store` resources, provided you run an SDK worker. The `file` and `github_repository` resource types need a cloud environment. If the scheduled job depends on attached files or an attached repository, point the deployment's `environment_id` at a cloud environment. If memory stores are all it attaches, the self-hosted environment with an SDK worker will do.